**How to begin setting up a new Claude for Government tenant**

These instructions are for a tenant administrator, meaning someone who manages an agency's whole Claude for Government deployment across all of its organizations. All of the work happens in the tenant admin portal.

**Start with the setup wizard.** Look above the navigation for the **Resume setup** banner and use it to open the wizard, which takes you through setting up a new tenant one step at a time. The banner stays in place until the tenant is fully set up.

**Add a second tenant administrator.** Go to the **Admins** page and add at least one more person. Doing so ensures that tenant-level access does not rest with you alone.

**Know where organizations are created.** The **Organizations** page lists every organization in your tenant. From it you can create new organizations and open the admin view of any existing one.

**Know where sign-in is handled.** The **Identity and access** page holds four jobs:

1. connecting single sign-on
2. managing the SCIM provisioning token
3. writing routing rules, which place users into organizations
4. finding out why a particular person cannot sign in

**Check for anything still in the way.** Open the **Readiness** page to see what is blocking your organizations from using Claude. For each item, the page also shows where it is resolved, so you can go to the right place to clear it.